**Troubleshooting Claude Code: "restricted by your organization's settings"**

These symptoms appear for members of Claude Enterprise organizations whose admins have disabled models in the claude.ai admin console (Claude Code v2.1.187 or later).

**A model is missing from the `/model` picker.** Restricted models are hidden there. The picker refreshes only when a session starts, while an access change applies to new requests within about a minute. If an admin has just granted you a model, start a new session to see it listed.

**A notice appears at startup.**

```
Model "<name>" is restricted by your organization's settings. Using <model> instead.
```

Something named a restricted model: the `--model` flag, the `ANTHROPIC_MODEL` environment variable, or the `model` setting. The session still starts, on an allowed model. Check those three places for the restricted name.

**A switch is refused mid-session.**

```
Model '<name>' is restricted by your organization's settings. Run /model to choose a different model.
```

You typed `/model <name>` for a restricted model. Nothing changes, and the session carries on with the model it already had. Run `/model` without a name to see what you can pick.

**An alias gives you a different version than expected.** A model family alias, such as `opus`, stands for a family without naming a version. When your organization restricts the version that the alias usually resolves to, Claude Code falls to the newest version of that family that is still permitted. When no version is permitted, `/model opus` is rejected, and `opus` given through `--model`, `ANTHROPIC_MODEL` or the `model` setting starts the session on an allowed model.

**You need something that works now.** Haiku models can't be disabled through organization model restrictions, so this control always leaves you at least one usable model.